**Q: A teammate says putting `github.com` on our srt allowlist is riskier than it looks, because data could leak out through it. Is she right?**

She is. The README for Anthropic Sandbox Runtime (srt) warns that allowing broad domains like `github.com` may allow data exfiltration, meaning a sandboxed process sending data out of your environment. For example, allowing `github.com` lets a process push to any repository. srt's network filtering restricts which domains can be reached and does not otherwise inspect the traffic passing through its proxy.

The same warning names a second risk: in some cases it may be possible to bypass srt's network filtering through domain fronting.